**`resume` with `RedisSessionStore`**

`resume` is the `ClaudeAgentOptions` field that names an earlier session to continue. In the Claude Agent SDK for Python, setting it together with `session_store` resumes a session from `RedisSessionStore`, the reference Redis adapter for the `SessionStore` transcript protocol. Here `store` is an already constructed `RedisSessionStore`, and `"previous-session-id"` stands for the ID of the session to pick up:

```python
async for message in query(
    prompt="Continue where we left off",
    options=ClaudeAgentOptions(
        session_store=store,
        resume="previous-session-id",
    ),
):
    ...
```